Each linked cloud account belongs to a single Anthropic organization at any given time. The term covers an AWS account, Google Cloud project, or Azure subscription that you've proved you administer, so that your organization's Anthropic programs can apply where you use Claude. A second organization can't link the same account while the first link stands. You also can't change the link on your own: unlinking the account, or moving it to a different organization, is done only by Anthropic.